Enable the Compliance API first if your Claude Enterprise organization wants circuit breaker trips from Inference hooks to be recorded, because recording depends on it. With the API enabled, the Activity Feed gains one entry for every trip rather than one for every affected request. That lets your security team, or a vendor, raise alerts from tools they run today, such as a SIEM consuming the feed. The activity to match is named `inference_hooks_circuit_breaker_tripped`.